A one-time code should be entered or approved only if the person actually requested it, and only after they have read the site name on the prompt. That rule applies when Claude is working in the built-in browser of Claude Desktop and a website demands such a code. To help keep a typed code from landing in the chat, Claude can present its secure sign-in form for the entry. Certain sites require the person to type the code themselves, and the sign-in codes feature is unavailable in some organizations.